A developer maintains a study-guide app where teachers upload lecture PDFs for Claude to work from. His cleanup script prints the stored files correctly, then fails with HTTP 403 on its first attempt to remove an old one.

The script runs against Claude Models on Google Cloud (Anthropic managed) with `roles/claude.viewer`. Listing succeeds because `files.list`, the IAM permission for `GET /v1/files`, is held by all three predefined roles: Admin, User and Viewer. Removal uses `DELETE /v1/files/{file_id}`, which requires `files.delete`, and only `roles/claude.admin` and `roles/claude.user` have that.

Uploading follows the same split. `POST /v1/files` requires `files.create`, again limited to Admin and User, so the service that accepts teachers' PDFs can't run as Viewer either. Granting `roles/claude.user` on the Google Cloud project gives the cleanup script the delete permission it lacks.